**Cheaper model, lower effort, caching, batching... how do I decide which saves more on Claude?**

*We've argued about it in three meetings now and everyone's just guessing, me included.*

Claude Platform has a page for this decision: Cost Optimization, at `https://platform.claude.com/docs/en/about-claude/models/optimizing-for-cost-and-intelligence.md`. It presents measured cost levers, so your team can work from figures. The page covers the savings from caching and from batching, and it compares cost per task across effort levels and across models, which speaks to your first two options. It also describes budget controls and gives multi-model guidance, useful if you end up with more than one Claude model in the system. For the plain per-million-token input and output rates, see the separate Pricing page at `https://platform.claude.com/docs/en/about-claude/pricing.md`.